A stable URL, a restart button and a Tokyo region are the reasons Fly.io is recommended for hosting the event server of Anthropic's Agent Battle workshop, though Cloud Run or any Docker host can be used instead. The host follows `event/README.md` and comes away with two values: the public `EVENT_URL` and a self-chosen `ADMIN_KEY`, which has to stay private. Seeing the status cards load after signing in at `EVENT_URL/admin` confirms the deployment works. This deploy opens the one-time preparation, roughly 30 minutes in total, described in Agent Battle's HOST.md.